**Reviewer wants to delete my second code execution case as dead code** *Our Go handler for the Claude API has cases for both `BashCodeExecutionToolResultBlock` and `CodeExecutionToolResultBlock`. We declare one code execution tool. Is one case redundant?*

Keep both. In the Anthropic Go SDK, `CodeExecutionTool20260521Param` returns `BashCodeExecutionToolResultBlock`, but the block type also depends on the other tools in the request. When one of them lists code execution in its `AllowedCallers`, the output can come back as a `CodeExecutionToolResultBlock` instead. `web_search_20260209` and later versions list it by default, so adding such a web search tool is enough to make the second case reachable.

```go
switch b := block.AsAny().(type) {
case anthropic.BashCodeExecutionToolResultBlock:
    fmt.Println("bash result:", b.Content.Type)
case anthropic.CodeExecutionToolResultBlock:
    fmt.Println("code execution result:", b.Content.Type)
}
```